**Before I add a plugin I like to know what it bundles. My understanding is that Certificate Maker for Claude has two parts, and one of them connects to an outside address. Is that correct?**

That's correct. Under "What's included", the Claude marketplace listing for the Certificate Maker plugin shows two components. The first is Pagespool for CairoSVG, which connects to api.pagespool.com. The second is named certificate-maker, and it is described as being for use when someone wants a certificate, an award or a diploma to print, whether a single one or one for each name on a list. The plugin as a whole turns a list of names into printable certificates, with one page for each person.